The "Fast Decision Tree" in the Zoom plugin's Video SDK runbook (partner-built, in Anthropic's `knowledge-work-plugins` repository) connects three Zoom Video SDK symptoms to their causes. No media stream points to the lifecycle order, where `getMediaStream` must come after `join`. Only local video working means that the event-driven remote attach flow is missing. Join auth errors indicate a mismatch in the JWT (JSON Web Token) claims or an expired token.